**Writing a runbook for gap-free Docker Compose changes to our Claude Enterprise MCP tunnel. OK to split the steps across two terminals?**

Keep them in one shell, opened in the install's deployment directory. The method starts a second Compose project before stopping the first, and later commands use the `OLD` and `NEW` project-name variables that an earlier step sets.

Your runbook should follow this sequence:

1. Make the change.
2. Start the new proxy (`mcp-proxy`).
3. Start the new tunnel client (`tunnel-client`).
4. Test the new project with tool calls from Claude.
5. Stop the first project.

Steps 2 to 4 each have a check, and you continue only when it passes. Note the method's four conditions too, which cover the tunnel client limit, the services and settings in `docker-compose.yaml`, and the Docker network.